**Which attempt counts when the repeat goes through?**

A public library's developer got a server error while creating a reading-list plugin, sent the same request again, and received a normal success. He drafts a cleanup task to hunt for whatever the first request might have left behind.

For Create a plugin in the Plugins API on Claude Platform, the resend is itself the check on the failed attempt. A marketplace normally holds only one plugin with a given name. If the first request had created the plugin, the repeat would be expected to return `409 plugin_name_taken`. A success therefore means that the first attempt almost certainly stored nothing.

The developer goes on with the new response and uses the plugin that it returns. This reasoning covers Create a plugin only. After a failed Create a version request, you list the plugin's versions first, since a repeated upload can store the same files twice.